**Q: My `confirm` auto-approves plain clicks and only prompts for typing. The desktop has an email client and a billing app open. Fine?**

No, put clicks behind a person's approval there. In the Anthropic Python SDK's computer toolset (beta class `BetaAbstractComputerToolset20260801`), the `confirm` callback is asked before each call, but all it receives is the tool and its input. For a `left_click` at `[640, 360]`, it has no view of what that click does on the screen, so it cannot distinguish a harmless spot from a Send button. Whenever the desktop contains applications that can send, pay or delete, and an email client and a billing app both qualify, have a human approve clicks in addition to typing.